**Tool list for the Cloudflare connector in Claude?**

There are eight tools in the Cloudflare connector for Claude, as given on its Claude marketplace listing on claude.com:

- `docs`
- `search`
- `execute`
- `whoami`
- `submit_feedback`
- `workers_diagram`
- `d1_studio`
- `d1_raw`

These belong to a connector built for creating websites and applications and managing a Cloudflare account from Claude. Its stated capabilities are searching the Cloudflare API and docs, reading, creating, updating or deleting account resources such as Workers, DNS, R2, D1, KV and Zero Trust, and offering interactive apps that diagram a Worker and query D1 databases. Two of the eight names begin with `d1_`, and one begins with `workers_`.